**How to get access to Enterprise Frontier Safeguards on Claude Platform**

Enterprise Frontier Safeguards (EFS) is a beta feature that you set up in the Claude Console. It applies to every request to every model in a workspace where you turn it on. Your organization needs access before any workspace can use it.

1. **Confirm your role.** Setup requires the Organization Admin role in the Claude Console, and an Organization Admin is the person who accepts the terms for the organization. Skip the acceptance step if your Anthropic account team has already given the organization access.
2. **Confirm eligibility.** Only eligible organizations can get EFS, so apply first if Anthropic hasn't approved yours. EFS is limited to your organization's internal use unless Anthropic approves your company to offer it to your customers.
3. **Accept the terms.** Open the Programs page at `https://platform.claude.com/settings/programs` and click **Accept terms** on the **Enterprise Frontier Safeguards** card. When that button is missing, sign in to the Verification Portal at `https://portal.anthropic.com`, select your organization, and click **Accept terms** there.
4. **Read the portal card if it shows a different button.** **Apply** means your company has to apply for EFS. **View** means your company has already applied, and the next step is to wait for the decision.
5. **Verify the result.** Once the organization has access, the Programs page shows **Enterprise Frontier Safeguards** with a **Configure** button.

Acceptance also enables an Organization Admin to turn off Anthropic Human Review. With EFS on for a workspace, that review is always off, and your organization is responsible for reviewing any Safety Cases that Anthropic sends. Getting access does not turn EFS on for any workspace; that is a separate, later step.